A manufacturer runs its maintenance agent's sessions in a sandbox that it hosts itself. Machine logs are exposed by an MCP server that lives inside the factory network, and the developer wants the agent to query those logs.

Claude Managed Agents (beta) has a route for this setup. For sessions that run in a self-hosted sandbox, the environment worker can serve custom tools from the sandbox. A custom tool is a user-defined operation: Claude emits a structured request for it, and code on your side runs it and returns the result. The tools that the worker serves can include ones that wrap an MCP server inside your network.

The developer can define a custom tool such as `logs_query` that wraps the factory's MCP server, then have the environment worker serve it. This option applies to sessions in a self-hosted sandbox.